A customer emails a job shop three paragraphs describing a part with a half-inch hole, attaches no drawing, and never says how tightly the hole must be held. The inside sales coordinator wonders how to record what is known and what is not.

In the claude-for-manufacturing plugin's geometry estimate contract, text specs with no drawing are path A, which supports only a ROM, a rough estimate that is not a firm quote. Since no drawing exists, `drawing_revision_priced_to` is null and `origin` is `built_from_text`. Each feature carries `reading_basis: from_text`. The unstated tolerance goes in `unreadables`, because a firm price depends on it.

```yaml
geometry_path: A
drawing_revision_priced_to: null
model: { origin: built_from_text }
features:
  - { type: through-bore, count: 1, dimension: "Ø0.500 in", tolerance: null, tolerance_driver: false, surface_finish: null, reading_basis: from_text, source_ref: "rfq email, para 3" }
unreadables:
  - { what: "bore tolerance", where: "rfq email, para 3", why: "no tolerance stated and no drawing; a firm price depends on it" }
```